`anthropic_federation_rule_workspace`, the resource in the public beta Anthropic Terraform provider that enables a federation rule for a workspace, supports import. An existing one is brought in with the `terraform import` command and a composite ID: the federation rule ID comes first, then a slash, then the workspace ID.

```shell
terraform import anthropic_federation_rule_workspace.example_federation_rule_workspace '<federation_rule_id>/<workspace_id>'
```